**Q: Can someone paste working YAML for raising Claude Code's stream idle timeout from a Claude apps gateway policy?**

This `gateway.yaml` fragment sets `CLAUDE_STREAM_IDLE_TIMEOUT_MS` in a `match: {}` policy keyed `cli`:

```yaml
managed:
  policies:
    - match: {}
      cli:
        env:
          CLAUDE_STREAM_IDLE_TIMEOUT_MS: "1800000"
```

The value is written as a quoted string, and `1800000` is the starting point when you don't know your longest thinking pause. If your existing policy uses the `code` or `settings` key, put `env` under that key instead. Should this be the gateway's first policy to deliver settings, it turns off most MDM and `managed-settings.json` settings by default. Restart the gateway and then Claude Code to apply the change.